An online tutoring company has a Java job that registers its Amazon S3 bucket with Anthropic and then points a workspace at that bucket. The engineer never supplied a beta value for the registration call, so he assumes the workspace call is covered too.

The two kinds of request are treated differently. In Enterprise Frontier Safeguards (beta), customer-owned storage places a workspace's Sealed Safety Data in your own bucket. Anthropic's SDKs add `anthropic-beta: efs-2026-10-01` automatically to requests on External Storage, which is Anthropic's record of that bucket. They leave the header off workspace requests that set `inference_data_privacy`, such as those that attach or detach the storage.

The engineer therefore has to hand `efs-2026-10-01` to the Java SDK explicitly on those workspace requests. Python, TypeScript, C#, Go, PHP, Ruby and Rust callers follow the same rule.